After a university library redesigned its search page, the web team's existing automated checks no longer matched the site. Amara, who maintains them, would rather update what she has than rebuild everything.

The mabl plugin in the Claude marketplace is the MCP server for mabl, a test automation harness. Its listing says users and their coding agents can maintain automated end-to-end test suites with it, and the server's editing tools include:

```
edit_mabl_data_table
edit_mabl_environment
edit_mabl_flow_steps
edit_mabl_plan
edit_mabl_test_metadata
edit_mabl_test_steps
```

All six begin with `edit_mabl_`. Tests have two separate tools, `edit_mabl_test_steps` for steps and `edit_mabl_test_metadata` for metadata. Flows have `edit_mabl_flow_steps`, while data tables, environments, and plans each have one tool in this group. Since the redesign changed how the search page is used, the two step-editing names are the closest match to Amara's job.